**`!fast` in threads and direct messages**

In Claude Tag, every Slack thread that Claude takes part in has its own session, and `@Claude !fast` sent in a thread turns on fast mode (faster output at a higher per-token cost) for that thread's session. In a channel thread that Claude hasn't joined yet, the command starts the session in fast mode, moving a non-Opus model to Opus as usual, so your next request there runs fast from the start. In a direct message, the command works only within a thread where Claude is already working.